An engineering lead at a tutoring company has two Zoom integrations to plan: a backend service on the company's servers and a desktop app that tutors install. He wants to know whether both need the extra protection step during sign-in.

The PKCE guide in the Zoom partner-built plugin (anthropics/knowledge-work-plugins on GitHub) answers by client type. PKCE, or Proof Key for Code Exchange, is a security extension to OAuth 2.0. The guide says it is required for public clients, which run client-side and cannot store secrets: mobile apps, single-page apps (SPAs) and desktop apps. It is optional for confidential clients, which run server-side and can store secrets, such as backend servers and traditional web apps.

By that division, the tutors' desktop app must use PKCE. The backend service may use it but does not have to.